Email me a sign-in link is the option that Claude for Government tenant administrators use to get into the web portal before single sign-on has been connected. The administrator types their email, selects it, and then opens the link that arrives in their inbox. Once single sign-on is in place, administrators still have the emailed link available as a fallback, and it works for addresses at a verified domain.